KV (key-value) cache representations and cryptographic hashes are what Claude's prompt caching holds in memory for a cached prefix. They remain there for the cache TTL, meaning the entry's lifetime, and are promptly deleted after expiry. The prompts themselves and Claude's outputs are not stored. This handling makes up prompt caching's zero data retention (ZDR) eligibility on `/v1/messages`, and restrictions apply to Covered Models.